Two user profiles can end up side by side after setup: an older one that is already approved for the entire application, and another that setup created. Keep using the older, approved one. The requirement behind this, on the Claude Platform whole-application path for Enterprise Frontier Safeguards (EFS), is a single user profile that is approved for the whole application, and the existing profile already satisfies it.